**Q: I saw Anthropic has something called "Modernizing Legacy Code with Claude Code." Is that a written guide or a course?**

It is a webinar. "Modernizing Legacy Code with Claude Code" is offered by Anthropic on demand, and it is presented by two Anthropic groups, the Applied AI team and the Claude Code team. The format centers on live demos in which Claude Code modernizes real codebases. The featured speakers are Belinda Neal, Managing Director for Financial Services at Anthropic; Harsh Patel, from Applied AI at Anthropic; and Morgan Lunt, from Claude Code at Anthropic.